**Archiving a tunnel with a fresh token**

After an MCP Tunnels (private beta) deployment has been stopped during decommissioning, the tunnel itself is archived through Anthropic's API. The same action is part of the response to a suspected breach. It should run with a newly generated API token that gets revoked afterward. The request is a POST to the tunnel's `archive` path:

```shell
curl -X POST "https://api.anthropic.com/v1/tunnels/${TUNNEL_ID}/archive" \
  -H "Authorization: Bearer $API_TOKEN" \
  -H "anthropic-version: 2023-06-01" \
  -H "anthropic-beta: mcp-tunnels-2026-02-24"
```